A completed practice profile for the corporate-legal plugin (Anthropic's claude-for-legal repository) may still sit at the old cache location, `~/.claude/plugins/cache/claude-for-legal/corporate-legal/*/CLAUDE.md`. If that file is populated, with no `[PLACEHOLDER]` markers, and no CLAUDE.md exists at the config path `~/.claude/plugins/config/claude-for-legal/corporate-legal/CLAUDE.md`, Claude's instructions are to copy it over and let the user know what was moved. This is the migration step of the plugin's cold-start-interview skill.